Forgot to save a reference point before uploading a version through Claude Platform's Plugins API? After a `5xx` or a lost response from Create a version, you can still narrow the search: list the plugin's versions and inspect those created since your first attempt. When a reference point does exist, inspect only the versions newer than it. The value to save for that purpose, before each upload, is the plugin's `latest_version_id`.